**Calling Claude from an existing C# inventory app**

Priya maintains a warehouse inventory application written in C#. Her manager wants short, readable summaries of the day's stock movements, and she has started sketching her own HTTP request code to reach Claude. Before she writes more plumbing, she wonders whether a ready-made library exists for her language.

It does. The Anthropic SDK for C# provides access to the Claude API from C# applications, which is exactly her situation. She adds it to the project from NuGet, the .NET package registry:

```bash
dotnet add package Anthropic
```

The `Anthropic` package is the official SDK as of version 10 and later, and it requires .NET Standard 2.0 or newer. Once it is installed, her code creates an `AnthropicClient` and sends requests to Claude through `client.Messages.Create`.